Newly hired onto an operations team, Priya is asked to explain which piece blocks an agent's network request, which piece logs it, and which piece judges whether a policy is too broad.

For the openshell-policy reference in anthropics/claude-quickstarts, which runs Claude Managed Agents tools in NVIDIA OpenShell sandboxes, those are three components. Each sandbox has a supervisor that enforces the policy outside the agent's process and streams every network decision to the gateway as an OCSF event.

The OpenShell gateway runs on the sandbox host. It handles sandbox lifecycle, policies, the inbox of proposals that agents send asking for rules, hot reload of network rules, and a buffered stream of each sandbox's log.

The third piece, `openshell-prover`, also runs on the sandbox host. It makes every containment decision, meaning whether a policy stays inside the signed ceiling of access a person set.